When a request goes beyond what its key is allowed to do on the Claude Compliance API, the response explains the gap. You can compare what you have with what is accepted in one line:

```json
{"error": {"type": "permission_error", "message": "Missing required scopes. Got: ['read:compliance_activities'] Needed one of: ['read:compliance_user_data', 'read:org_audit']"}}
```

This key carries `read:compliance_activities`, and the endpoint would take either `read:compliance_user_data` or `read:org_audit`. On a delete endpoint, expect the label `Needed: [...]` instead. The HTTP status is 403 and the error type is `permission_error`.